A deployment that cleared customers' security, privacy, and compliance bar at the speed those customers expected was one of three success criteria the finance AI company Rogo set for its use of Claude. Strib Walker, its Head of Product, named the other two in a Q&A with Anthropic: artifact generation that Rogo's finance evaluators graded as production-grade, and measurable gains on the company's internal finance benchmarks.